The return value of `validate_command(command)`, Anthropic's example Python check for the Claude API bash tool, is always a two-item tuple. Acceptance is `(True, None)`; rejection is `False` plus a reason string.

```python
def validate_command(command):
    try:
        tokens = shlex.split(command)
    except ValueError:
        return False, "Could not parse command"

    if not tokens:
        return False, "Empty command"

    executable = tokens[0]
    if executable not in ALLOWED_COMMANDS:
        return False, f"Command '{executable}' is not in the allowlist"

    for token in tokens[1:]:
        if token in SHELL_OPERATORS or token.startswith(("$", "`")):
            return False, f"Shell operator '{token}' is not allowed"

    return True, None
```

`ALLOWED_COMMANDS` and `SHELL_OPERATORS` are sets of permitted executables and refused operators. Since the function catches only obvious mistakes, acceptance is no proof of safety.